The Common Room plugin's contact-research skill does not stop when a Contact search finds nothing. It has Claude say "Common Room doesn't have a record for this person" and turn to Prospector, the Common Room data it uses for people outside the workspace, searching by name and company. Given only an email, Claude treats the email's domain as the company and asks for the name. Given only a LinkedIn URL, a Twitter/X or GitHub handle, or a name, it asks for the name and company, since Prospector can't be searched by email or profile URL.